**A stale date in the system prompt: append instead of re-rendering**

Re-rendering `system` so that it shows today's date changes content the Claude API has already received. With preserved thinking (Claude Haiku 5.5, Opus 5.5+, Sonnet 5.5+ and others), the reasoning produced after that point is dropped or the request fails. An intended change like this one is delivered as a new message at the end of the conversation, the way Anthropic's agent products deliver theirs. A rewrite nobody intended, such as a lossy round trip through the app's own message types, is simply removed. Both repairs follow the append-only rule, under which the transcript is the source of truth.